After the data warehouse itself, the highest-leverage information to give a Slack analytics agent is business context, in the view of Anthropic's data team as of August 2026. The team named three forms this can take: a knowledge graph, internal search, or simply incident and changelog feeds that are well organized. Key Slack channels are another option, since the agent can be set up to read them for context. The product that the team recommends connecting to these systems is Claude Tag.